**Tool reference: the 16 tools of Zoom Whiteboard for Claude**

The Claude marketplace listing for Zoom Whiteboard for Claude names 16 tools. They fall into four groups, of five, four, four and three tools.

*Creating whiteboards (five tools).* This is the largest group, and every name in it begins with `create_a_whiteboard`:

- `create_a_whiteboard`
- `create_a_whiteboard_by_script`
- `create_a_whiteboard_for_brainstorming`
- `create_a_whiteboard_for_meeting_summary`
- `create_a_whiteboard_for_strategy_analysis`

*Finding, updating and deleting whiteboards (four tools).* These tools manage whiteboards that already exist:

- `list_whiteboards`
- `get_a_whiteboard`
- `update_a_whiteboard_metadata`
- `delete_a_whiteboard`

*Managing collaborators (four tools).* A whiteboard's collaborators are handled by one tool each for adding, getting, updating and deleting:

- `add_collaborators_for_a_whiteboard`
- `get_collaborators_of_a_whiteboard`
- `update_a_whiteboard_collaborator`
- `delete_a_whiteboard_collaborator`

*Working with content (three tools).* The smallest group deals with whiteboard content:

- `whiteboard_content_get`
- `whiteboard_content_save`
- `whiteboard_content_delete`

The names follow two patterns. Thirteen tools put the verb first, as in `get_a_whiteboard` or `delete_a_whiteboard_collaborator`. The three content tools reverse the order: each starts with `whiteboard_content_` and ends with its verb. Among the collaborator tools, the add and get names use the plural "collaborators", while the update and delete names use the singular "collaborator". Adding the groups, five plus four plus four plus three, gives the full count of 16.